How many output tokens went to extended thinking can be approximated by subtraction: total output tokens minus the tokens of the final answer. One Claude Cookbook run on Claude Sonnet 5.5 showed 1595 output tokens and an answer of about 518, leaving roughly 1077 for thinking. The total is `response.usage.output_tokens` from the Anthropic Python SDK's `client.messages.create`. The answer's share is only a rough word-count guess, computed for each `text` block as `len(block.text.split()) * 1.3`.

```python
answer_estimate = sum(
    len(block.text.split()) * 1.3
    for block in response.content
    if block.type == "text"
)
thinking_estimate = response.usage.output_tokens - int(answer_estimate)
```